**Is removal by code different from removal by an owner?**

There is no difference in the operation: a channel deleted programmatically goes through the same removal that an organization owner would carry out in claude.ai. Two conditions govern the programmatic route. The organization has to be a Claude Enterprise organization, since no other kind has access, and the interface is still a beta, identified by the header value `experimental-claude-tag-2026-10-21`. That interface is the Claude Tag API.